**Scan Codebase and Scan Changes compared**

The Claude Security plugin, listed in the Claude plugin marketplace and in beta, brings the vulnerability detection and patching capabilities behind Claude Security to Claude Code. It scans for vulnerabilities and generates patches with researcher agents and adversarial validation. Two of its options are scans, and they differ in what they are aimed at.

**Target.** Scan Codebase takes in the entire repository, and that includes code written by someone other than the user. Scan Changes has a narrower target: a pull request, a single commit, or the changes on a branch.

**Method.** Scan Codebase builds a map of the repository's architecture, threat-models each component, spreads research agents across the code, and verifies their findings. Scan Changes points that same analysis at the selected changes.

**Context.** A narrower target does not mean narrower reading. In Scan Changes, the research agents still read the whole repository for context. They are not limited to the diff, meaning the lines that were added, removed or altered.

**Where Scan Changes fits.** It can run in two places: in CI (continuous integration), or on the developer's machine before the code is committed.